AIKKA, the voice survey tool of Pacific Community Ventures (PCV), runs on Claude Opus through the API. PCV moved to Claude exclusively after comparing how several AI providers categorized the same voice transcripts. The surveys themselves run among small business owners and their workers as part of the Good Jobs Community of Practice, a national PCV program.